`/v1/organizations/ip_allowlist`, the beta IP allowlist path of the Claude Admin API, has its own rate limits for each organization: 300 reads per minute and 60 writes per minute. They are counted separately from the limits of other Admin API endpoints. A write counts even when it leaves the list unchanged. A client that goes over a limit receives a 429 and should wait for the time given in the `retry-after` header.